A marketing operations specialist at a hotel group maintains a register of the outside services that her team's tools talk to. A colleague has just added a Claude plugin for paid social advertising, and she needs the name of its connection and the address it reaches.

The plugin is Windsor.ai for Social Ads, made by Windsor.ai, and it includes a connector named Windsor Social Ads. The connector is the part of the plugin that links Claude to an outside service, and this one connects to `mcp.windsor.ai`. The plugin's campaign creation, changes and reporting for Meta Ads, TikTok Ads, LinkedIn Ads, Pinterest Ads and Snapchat Ads are all described as happening through Windsor.ai. Her register entry therefore has two similar names to keep apart: Windsor.ai for Social Ads is the plugin, and Windsor Social Ads is the connector inside it.